**A permitted server folder that stopped working**

Olu administers a build server that developers reach from Claude Desktop over SSH. For convenience he had made `/projects` a shortcut to a larger disk and put that short path on the list of folders that Claude may work in. After an update, the path stopped working in Code sessions.

The shortcut is a symbolic link, and the list is the `allowedWorkspaceFolders` setting. Claude Desktop v18.19841.1 (2026-12-01) changed `allowedWorkspaceFolders` on SSH hosts, and a listed folder that is a symbolic link can stop working as a result.

The fix has two steps. First, Olu checks where the link leads; in his case it points to `/mnt/disk2/projects`. Second, he lists the project folders at that location, such as `/mnt/disk2/projects/billing`, in `allowedWorkspaceFolders`.